**If MCP credentials aren't part of the agent in Claude Managed Agents, how does a running session end up with the right one?**

Two links connect them. The agent definition declares an MCP server's name and URL with no authentication, and the secret goes in a vault, the Managed Agents credential store. The first link is on the credential: one of type `mcp_oauth` names the server it is for in `mcp_server_url`, for example `'https://mcp.slack.com/mcp'`. The second link is on the session, which gets the credential when the vault's ID is listed in `vaultIDs`. With the Anthropic PHP SDK's beta calls:

```php
$session = $client->beta->sessions->create(
    agent: $agent->id,
    environmentID: $environment->id,
    asyncTools: ['type' => 'enabled'],
    vaultIDs: [$vault->id],
);
```